**Typing a token at a prompt and saving it with mode `0400`**

To get a connect token onto a Docker Compose host of a Claude Enterprise MCP tunnel, enter it at a prompt and let `install` write it from standard input. An empty entry writes nothing, because of the `[ -n "$TOKEN" ]` test. From the deployment directory, run:

```bash
(
  sudo -v && printf 'Connect token: ' && read -rs TOKEN; echo
  [ -n "$TOKEN" ] && printf %s "$TOKEN" |
    sudo install -m 0400 -o 65532 -g 65532 /dev/stdin data/connect-token &&
    sudo ls -l data/connect-token
)
```

A current timestamp and a nonzero size confirm that `data/connect-token` was stored.